**I assumed that once we roll out Claude Desktop on our Macs, it stays on that version until IT pushes a new one. Is that right? And where does it end up on disk?**

By default it works the other way. Claude Desktop for macOS installs to `/Applications` and updates itself automatically when new versions are released. It stays on a fixed version only if auto-updates have been disabled via enterprise policies, which is the control to use when administrators on a Team or Enterprise plan want to handle updates themselves.

One condition applies to that location: with the app in the system `/Applications` folder, a user needs administrator access and write permissions to `/Applications`, `Claude.app` and all contained files for updating to work.